`.get_final_message()` lets Python code stream a Claude API request and still receive one complete message. It is called on the stream that `client.messages.stream()` opens, where `client` is the SDK client. The code does not have to handle individual events, and the request gains the timeout protection of streaming. For that reason, the best practice in the Claude API Python SDK is to stream by default, including when nothing is shown to a user along the way.

```python
with client.messages.stream(
    model="claude-opus-5-6",
    max_tokens=64000,
    messages=[{"role": "user", "content": "Analyze this problem"}]
) as stream:
    response = stream.get_final_message()
```